**Who decides the `anthropic-version` header when I call Claude through the Python SDK? My code never sets it.**

The Anthropic Python SDK does. It sends `anthropic-version` automatically, set to the API version for the SDK's major version. You can replace the value if you need to, either for all requests with `default_headers` or per request with `extra_headers`:

```python
from anthropic import Anthropic

# All requests on this client
client = Anthropic(
    default_headers={"anthropic-version": "My-Custom-Value"},
)

# Per request
client.messages.with_raw_response.create(
    max_tokens=1024,
    messages=[{"role": "user", "content": "Hello, Claude"}],
    model="claude-opus-5-6",
    extra_headers={"anthropic-version": "My-Custom-Value"},
)
```

Be careful with either form. Overriding default headers might result in incorrect types and in other unexpected or undefined behavior in the SDK.